The agent-maintained handoff is the primitive in anthropics/cwc-long-running-agents by which an agent leaves its own record for the next session. The agent scopes each session to one feature, writes to a structured `PROGRESS.md` as it works, and re-reads that file first on every restart. It also commits at meaningful checkpoints, which makes `git log` a second record. The hook `commit-on-stop.sh` is the backstop for anything still uncommitted at session end. The handoff exists because a fresh session has no memory of the previous one, and because Claude Code summarizes the history when a context window fills, which loses detail.